**Two habits for project tagging scripts**

Never trim, parse or reformat a project ID when calling the project tag endpoints (beta) of the Claude Admin API: it is an opaque string that goes out exactly as it came in. The second habit concerns order. Before touching any project, a script lists the organization's tag keys, and it ends the run if the answer is a `404` error. That opening request is `GET /project_tag_keys`, named List Project Tag Keys.